To reassure users, a real-estate comps app shows a rotating "Working…" message while its Claude Fable 5.1 agent pulls listings. The developer would rather display what the agent is really doing.

Claude Fable 5.1 writes short notes between tool calls about what it just found and what comes next. The API returns them as progress-update `thinking` blocks. Under the default `thinking.display` value, `"omitted"`, those blocks are empty, so the notes never reach the app.

One option is the beta `"updates"` setting, which requires the `thinking-display-updates-2026-08-18` header:

```json
"thinking": {"display": "updates"}
```

The app then renders each non-empty `thinking` block as a status line in place of the canned message. The other option is `display: "summarized"`, which delivers the same updates together with summarized reasoning.